**Q: For an MCP completion request I've been sending only `ref` and `argument` in the params and treating `_meta` as optional. Is that still fine?**

Not under the Model Context Protocol (MCP) schema version 2026-07-28. The params of a `completion/complete` request are typed as `CompleteRequestParams`, and three fields are required there: `_meta` (a `RequestMetaObject`), `ref` and `argument`. Only `context` is optional.

```ts
interface CompleteRequestParams {
  _meta: RequestMetaObject;
  ref: PromptReference | ResourceTemplateReference;
  argument: { name: string; value: string };
  context?: { arguments?: { [key: string]: string } };
}
```

So add `_meta` to every completion request your client sends. You can keep leaving out `context`, which supplies additional information for completions, when you have none to give.